**Exposing only some tools from an MCP server**

Tools in an MCP toolset are enabled by default for a Claude Managed Agents agent. To offer just one of them, disable the server's tools as a group and turn that one back on by name (1 to 128 characters). The group setting is the `mcp_toolset` entry's `default_config`, and the exception is an item in its `configs` array, which wins over the default. Permission policies layer the same way through `permission_policy` at both levels. `POST /v1/agents` accepts this under the beta value `managed-agents-2026-04-01`.

```json
{
  "type": "mcp_toolset",
  "mcp_server_name": "wiki",
  "default_config": {"enabled": false},
  "configs": [{"name": "search_pages", "enabled": true}]
}
```